**Can I treat "no more `event_delta` events arriving" as the sign that a Claude Managed Agents reply is finished?**

No. Live previews are best effort, and silence can mean that the server is under load and has shed the deltas for that event. In that case you hold a contiguous prefix of the text and get no further deltas for it, so the partial text can look like a short but finished answer. Shedding doesn't affect the buffered `agent.message`, the authoritative event emitted after the model request finishes, which still arrives complete. Never treat accumulated preview text as final. Wait for the `agent.message` whose `id` matches the deltas' `event_id`, discard your preview, and use that message's content. If the turn errors or is interrupted and no message comes, close the preview on `span.model_request_end`.